**Blocking a tool call in Claude Code with a stderr message**

A hook can stop a tool call in Claude Code and tell Claude why by printing its explanation to stderr and ending with a blocking exit status. Claude receives that stderr text as the denial reason, and the handling matches what happens when the hook returns `"deny"` in `permissionDecision`. For hooks on the `PreToolUse` event, the exit status that does this is code 2.